# Fail-Closed Behaviour in srt-proxy

`srt-proxy` runs the HTTP proxy of Anthropic's Sandbox Runtime (srt) on its own, with no sandboxed child. It holds no policy. A separate process called the decider receives each request the proxy would forward and returns a verdict for it, matched by a numeric request id. The design rule is to fail closed: the proxy forwards a request only when a well-formed allow for that id arrives in time, and any other outcome refuses it.

Time is measured by one timer, which belongs to the proxy. Each verdict gets 5 seconds. When that runs out, the client is answered 503 with `X-Deny-Reason: decider_unavailable`, and a verdict that turns up afterwards for the same id is dropped without effect. The proxy also forgets ids more than 4096 below the newest one and drops late messages for them.

A broken link is treated more severely than a slow one. A protocol violation in either direction kills the link, and this covers a malformed frame, a verdict for an id nothing waits on, and a second `need_body` (the verdict that asks for the request body). Every pending and later request is then answered 503, and the proxy shuts down. The death of the decider, seen as the end of its stream, is handled the same way: pending requests get 503 and the proxy exits. It never forwards a request with no decider.

Refusal also has no network side effects. The proxy resolves and connects to an upstream only after an allow, so a request that was denied, refused, timed out or malformed leaves the host with no DNS query and no connection.